**From a fresh clone to a running agent**

Before the first exercise can start, a cloned copy needs its dependencies and an Anthropic API key. Inside the cloned directory, with Python 3.10 or later, the participant installs packages and creates the environment file:

```bash
pip install -r requirements.txt
cp .env.example .env
```

The key is then pasted into `.env` after `ANTHROPIC_API_KEY=`. Running `./workshop check` (on Windows, `python workshop check`) confirms that everything works, and `./workshop demo` launches the opening exercise. This sequence is the quick start of the Agent SDK Workshop, the `anthropics/agent-sdk-workshop` materials for the Python Claude Agent SDK.